Old monitoring exports have piled up at a weather-alert service that writes its forecasts' plain-language summaries on Claude Platform on AWS. A developer plans a cleanup script: enumerate the exports, read each one's settings, try it out, and remove the unwanted ones. What must the script's role be allowed to do?

The exports are telemetry destinations, and each step has its own IAM action under the `aws-external-anthropic` prefix:

| Step | Route | Action |
| --- | --- | --- |
| List | `GET /v1/organizations/telemetry_destinations` | `ListAccountTelemetryDestinations` |
| Read | `GET /v1/organizations/telemetry_destinations/{id}` | `GetAccountTelemetryDestination` |
| Test | `POST /v1/organizations/telemetry_destinations/{id}/test` | `TestAccountTelemetryDestination` |
| Delete | `DELETE /v1/organizations/telemetry_destinations/{id}` | `DeleteAccountTelemetryDestination` |

All four actions are account-scoped. The statement granting them needs `Resource: "*"`, because a workspace ARN on them has no effect.